**Changed RoleDigest in the CloudFormation command for my EFS bucket. The stack was created on my first deploy. How do I clean up?**

With Enterprise Frontier Safeguards (EFS, in beta) customer-owned storage on Amazon S3, an edited `RoleDigest` can make **Test setup** report that Anthropic could not assume the verify role. Open the stack that deployed successfully in the AWS CloudFormation console and confirm on **Stack info** that **Created time** matches your first deploy for this bucket. If it does, delete the stack. Its bucket and KMS key stay behind, so remove that unused bucket yourself, along with any failed stack carrying the name shown in the **Connect storage** dialog's command. Finally, run that command with the file the dialog provides.